**Tiny controls on a 4K screen keep getting missed**

Picture a small checkbox on a 4K monitor whose screenshot is shrunk before being sent to Claude's computer use tool. Claude finds the right neighborhood, but the click does not hit the box. Very small targets, detail lost in downscaling a 4K+ capture, and a stretched or squeezed image are the likely explanations. Preserving the aspect ratio removes the distortion, while cropping to the area of interest or capturing at lower DPI limits the loss of detail. For close inspection, Claude needs the toolset's `zoom` member, which has to stay enabled and be implemented so that a region can be examined at full resolution.